**Entity-Level Controls in SOX 404 Compliance**

Section 404 of SOX requires management to assess the effectiveness of internal controls over financial reporting. The audit-support skill, part of the finance plugin in Anthropic's knowledge-work-plugins repository on GitHub, helps with that work and describes five common control types: IT general controls, manual controls, automated controls, IT-dependent manual controls and entity-level controls.

The skill defines entity-level controls as "broad controls that operate at the organizational level and affect multiple processes." Their reach sets them apart from process-level controls, which work inside a single process. Four of the skill's examples show this breadth. Tone at the top is listed together with the code of conduct. The risk assessment process is a second example. Audit committee oversight of financial reporting is a third, and the internal audit function, along with its activities, is a fourth.

Two statements in the skill describe how these broad controls relate to process-level ones, and both are qualified. Entity-level controls can mitigate, but they typically cannot replace process-level controls, so a company with an active internal audit function should still expect to need controls in its individual processes. When entity-level controls are effective, however, they may reduce the extent of testing needed for process-level controls. The word is "may", which makes the reduction a possibility and not a guaranteed result.

The audit-support skill assists with SOX compliance workflows but does not provide audit or legal advice, and it says that all testing workpapers and assessments should be reviewed by qualified financial professionals.